**Asking about site traffic in conversation**

Questions such as how much traffic a Webflow site gets, which pages are its top pages, and how engagement has moved over time can be put to Claude directly. Claude replies within the conversation. This way of measuring a site is one of four capabilities described for the Webflow plugin on the Claude marketplace, alongside design, content management and motion.